Mei administers Claude Code for an e-learning company. She wants to stop plugins that run code inside Claude Code, called mods, without breaking the lint hooks developers keep in their settings files. Later she may ship one in-house mod.

Both goals use `allowManagedModsOnly`, an option on the built-in guard, the policy mod that loads ahead of every mod a user installs. It goes in managed settings:

```json
{
  "pluginConfigs": {
    "cc-plugin-sec-default@builtin": {
      "options": {
        "allowManagedModsOnly": true
      }
    }
  }
}
```

For now, she sets this and doesn't enable any plugin that contains a mod. No installed mod runs, and settings hooks are untouched. When the in-house mod is ready, she keeps the option and installs that mod so that it counts as her organization's. A mod the organization merely turns on for members on claude.ai counts as a user's and is refused.